**Q: Terminal Claude Code gets through our token-checking proxy fine. Claude Desktop is blocked. Why?**

Claude Desktop sessions that connect to the Claude apps gateway through `bootstrapUrl` don't send the extra header. That header comes from `customHeadersHelper`, the Claude Code settings key (v2.1.341 or later) that names a script printing a short-lived token header for a proxy in front of the gateway. Claude Code attaches it when it signs in, renews the sign-in, fetches settings, or calls a model, which explains why the terminal works. The `bootstrapUrl` sessions in Claude Desktop arrive without it, so any proxy that requires the header blocks them.